An admin who looks for a way to halt activity recording in a Claude Console organization won't be able to do it alone if that organization has the Enterprise Frontier Safeguards (EFS) beta. On Claude Platform on AWS, the recording began when the EFS terms were accepted, and customers have no self-service means of ending it. The feature doing the recording is the Compliance API.